**Triage sheet: can the Activity Feed answer this Security posture question?**

Requests for reports on Security posture events often ask for data that the Compliance API's Activity Feed does not hold. The feed logs changes to attestations, the values that an organization saves for its security controls, and it leaves several things out. Use this sheet before promising a report.

| Request | Can the feed answer? | Reason |
| --- | --- | --- |
| Which control did this activity concern? | Yes | `control` holds an identifier such as `directory_sync_enabled`. |
| Group activities by automatic, manual and information-only controls | No | The kind of control is not recorded. |
| Show the comment behind an accepted risk | No | Comments are never included. |
| List attestations that have a comment | No | No field marks that a comment exists. |
| Alert each time the Security posture page is turned off or on | Not reliably | Not every toggle is recorded, so a detection rule can miss it. |
| Show where each control stands now | Use another route | The Security posture results endpoint gives current results. |

Three rows need a further note.

For `control`, do not derive meaning from the text of the identifier. It is an opaque string, and a value you have never seen should flow through to the report unchanged.

For comments, an edit does leave an indirect trace. Changing a comment requires saving the attestation again, and the feed records that like any other save with the same value, so it cannot be told apart from a save that left the comment alone.

For current results, expect the two sets of controls to differ. An activity may name a control that the results endpoint omits, so a lookup from one to the other has to tolerate finding no match.